MCP Apps is an extension to the Model Context Protocol (MCP) that lets an MCP server return an interactive HTML interface, which the host application renders directly in the chat. MCP Apps are a good fit for five kinds of use case: exploring complex data, configuring something with many options, viewing rich media, real-time monitoring, and multi-step workflows. Host support for the extension varies by client.